An interactive view for ordering food can open directly inside a Claude chat, provided that the client in use supports it. That feature belongs to Order by Cash App, a plugin in the Claude marketplace for ordering from local restaurants. Client support is the stated condition, so the listing promises the in-chat ordering view only for clients that have it.